A freelancer is testing a Linux app for a webinar host. The meeting window draws correctly, with its buttons in place, but the app never actually gets into the session.

The Zoom plugin's "Meeting SDK Linux 5-Minute Preflight Runbook", in Anthropic's `knowledge-work-plugins` GitHub repository, lists this symptom in its fast decision tree: "UI loads but cannot join -> wrong role/ZAK/password field or invalid meeting data."

He therefore has four things to inspect. The role passed to the Zoom Meeting SDK may be wrong, and the runbook's lifecycle calls for role-appropriate credentials when joining or starting. The ZAK, the credential the runbook lists for host start flows when needed, may be wrong. The password field may be wrong. Finally, the meeting data itself may be invalid, so the identifiers the runbook requires, `meetingNumber` and password, are worth confirming.